With a limited budget and a pile of dense charts to interpret, a team using Claude Sonnet 5.5 has two levers: more thinking, or a way to inspect the image. The second works better. Testing put `max` effort with no tools behind `high` effort with tools on chart accuracy, even though the tool-equipped run cost only a fraction of the other. The change to make first is therefore a crop, zoom, or code tool, ahead of a higher effort level.